Twenty cents per million tokens can come from two different calculations: 5% of Claude Opus 5.6's $4 input price, or 2.5% of Claude Fable 5.2's $8. Claude Opus 5, at 10% of $5, lands at $0.50. The 5% rate also covers Claude Opus 5.5, Sonnet 5.6 and Sonnet 5.5, while 2.5% extends to Claude Mythos 5.2, Fable 5.1 and Mythos 5.1. These percentages are the model-specific prompt caching read rates.